**Useful before the admin connects anything**

Owen teaches at a coding bootcamp whose Slack just gained Claude. The admin has not connected any outside tools yet. Owen has a CSV of survey scores and a sixty-message thread about curriculum changes, and he assumes he has to wait.

He can begin now. Even with nothing connected, every Claude Tag session starts from the same baseline:

- It reads its own thread and the channel's history, including pinned items.
- It searches the workspace's content.
- It writes and runs code inside the sandbox, the isolated environment built for the thread.

Owen posts the CSV, tags `@Claude`, and asks for a chart of scores by cohort. In the curriculum thread he asks for a doc of the decisions. Both results come from the baseline with nothing wired up. Reaching systems outside Slack is what the admin's connections add.